Every afternoon, a fourth-grade teacher means to jot down what worked in the day's lesson and adjust tomorrow's plan. His sticky notes pile up unread, and the reflection happens only when he remembers. He would like to see how another teacher makes this a regular routine with AI.

The Claude Academy tutorial "Claude for Teachers in action" shows that routine. In it, an elementary school teacher uses Claude for Teachers to reflect on each day's lesson and plan the next day's, on a schedule she sets herself. It is a tutorial rather than a course, and it presents a daily reflect-and-plan workflow in use. He can open it from the Claude for K-12 collection at academy.claude.com/collections/k-12.